The row-drop is part of the model × effort cost walk, a search over a grid with Claude model tiers as rows and effort rising to the right. After a cell passes the eval's quality floor and becomes the incumbent, the row-drop removes the rest of that tier's row. It rests on cost alone: each cell to the right costs more than the passing cell, so none can beat the incumbent, whether or not it would clear the floor. The rule therefore needs no quality assumption and holds when quality is non-monotonic in effort.